An independent tax adviser has years of notes and reference material. While looking at a plugin for building free client-attracting offers from Claude, he wonders whether it has any place to add knowledge, ask questions of it and remove entries later.

The Productised plugin, listed in the Claude marketplace with the tagline "AI-Powered Inbound for Claude", has four tools with "brain" in their names:

- `add_brain_memory`
- `add_brain_source`
- `brain_ask`
- `delete_brain_item`

Their names line up with his three needs. Two of them add to the brain, one a memory and one a source. `brain_ask` is the one named for asking, and `delete_brain_item` is the one named for removing an item.

Productised also lists a separate tool, `add_mcp_connection`, whose name refers to adding an MCP connection. All five tools appear in the Tools list on the plugin's marketplace page.